**Q: A colleague told me the metrics table on Page 1 of an initiating-coverage report only has operating figures like revenue and margins, with valuation multiples saved for later pages. True?**

Not true. The Page 1 table in the initiating-coverage skill's report template, from the equity-research plugin of Anthropic's anthropics/financial-services repository, is a financial and valuation metrics table, and it includes multiples. It has nine rows.

Six rows cover financial results: Revenue ($M), Revenue Growth (%), Gross Margin (%), EBITDA ($M), EBITDA Margin (%) and EPS ($). EBITDA is earnings before interest, taxes, depreciation and amortization, and EPS is earnings per share. The last three rows are valuation multiples: P/E (x), EV/Revenue (x) and EV/EBITDA (x), where P/E is price to earnings and EV is enterprise value. The table sits at the bottom of the page.